**Five changes `user_profile.program_status_updated` does not report**

`user_profile.program_status_updated` signals possible Enterprise Frontier Safeguards (EFS) status changes by webhook on Claude Platform, but five kinds of change bring no event:

1. A move to `pending` caused by the platform marking a customer.
2. A decline of a user profile that has no EFS approval.
3. A change made before the webhook endpoint is registered, or while it is disabled.
4. A change whose last delivery retry fails.
5. The deletion of a user profile.

A platform offering EFS needs a scheduled check to catch these.